**Which redirect URI each Claude Office add-in sign-in path uses**

On Office desktop and Mac, the Nested App Authentication broker for Claude's add-ins uses `brk-multihub://pivot.claude.ai`. Office on the web cannot broker tokens natively, so it relies on a Microsoft Authentication Library (MSAL) response bridge at `https://pivot.claude.ai/msal-redirect.html`. Both are on the single-page application platform. Admin consent ends at the Web platform URI `https://pivot.claude.ai/auth/callback`, a confirmation page that Google sign-in for Vertex AI also uses for its authorization-code redirect. A Microsoft access token appears in none of these URLs. All three belong to the Microsoft Entra application named Claude for Office.